Spotify's standardization work, which meant driving more consistent code bases and more alignment on tools and frameworks, began as an investment to simplify things for humans and make them more productive. Niklas Gustavsson, Chief Architect and VP of Engineering, told Anthropic's Boris Cherny on Office Hours that it transitioned really well to agents. His explanation, given without naming a model version, was that Claude finds inspiration in other code in Spotify's repositories and will be more confused if that code looks ten different ways.